**What actually is a "skill" in Claude? Is it a program I have to install?**

Anthropic's "Complete Guide to Building Skills for Claude" defines a skill as a set of instructions, packaged as a simple folder, that teaches Claude how to handle specific tasks or workflows. So the core of a skill is guidance written for Claude, and the folder is the container that holds it. Each skill is aimed at particular work, such as producing documents in a team's house style or carrying out a process with several steps.